**`stop_reason.event_ids` in an approve-all loop (Python)**

`stop_reason.event_ids` lists the tool calls still waiting on you when a Claude Managed Agents session (beta) emits `session.status_idle` with `stop_reason.type` `requires_action`. The Python loop below sends an `"allow"` confirmation for every listed ID and exits on `end_turn`. Use it only when the session has no custom tools and doesn't run in a self-hosted sandbox.

```python
with client.beta.sessions.events.stream(session.id) as stream:
    for event in stream:
        if event.type == "session.status_idle" and (stop_reason := event.stop_reason):
            match stop_reason.type:
                case "requires_action":
                    for event_id in stop_reason.event_ids:
                        client.beta.sessions.events.send(
                            session.id,
                            events=[
                                {
                                    "type": "user.tool_confirmation",
                                    "tool_use_id": event_id,
                                    "result": "allow",
                                },
                            ],
                        )
                case "end_turn":
                    break
```